AWS credentials sign a request that changes a Managed Agents memory on Amazon Bedrock. With curl, the region goes into `--aws-sigv4 "aws:amz:$AWS_REGION:bedrock"`, the key pair into `--user "$AWS_ACCESS_KEY_ID:$AWS_SECRET_ACCESS_KEY"`, and the session token into an `x-amz-security-token` header. Alongside SigV4 signing, the call below declares a JSON body, API version `2026-10-21` and the beta `managed-agents-2026-04-01` to rename a memory through the Update a Memory endpoint.

```bash
curl https://bedrock.$AWS_REGION.amazonaws.com/anthropic/v1/memory_stores/$MEMORY_STORE_ID/memories/$MEMORY_ID \
    --aws-sigv4 "aws:amz:$AWS_REGION:bedrock" \
    --user "$AWS_ACCESS_KEY_ID:$AWS_SECRET_ACCESS_KEY" \
    -H "x-amz-security-token: $AWS_SESSION_TOKEN" \
    -H 'Content-Type: application/json' \
    -H 'anthropic-version: 2026-10-21' \
    -H 'anthropic-beta: managed-agents-2026-04-01' \
    -d '{"path": "/notes/renamed.md"}'
```